**While linking a cloud account in the EFS application, I got asked whether it's internal use or customer use. Can I just pick one and fix it later?**

Find out the real answer before you choose. When you link a cloud account in the Enterprise Frontier Safeguards (EFS, in beta) application, Anthropic's Verification Portal can ask whether that account is for internal use or customer use. Changing your answer afterward can require a support request.

As a reference point, products for people outside your company count as **Customer use**. If you aren't sure what runs in the account, check with your cloud admins and product team before you respond.